At a rural school, a teacher has been burned by lessons that call for an article she cannot find or a map that never arrived with the handouts. The classroom-ready rule in Anthropic's `k12-lesson-differentiation` skill says the tiers run on what the teacher already holds. Any resource named in a worksheet or the plan must be one of three things: a printed block in the package, equipment the classroom has, or a sourced resource with its access path stated. That path means the exact title and source, plus a link when one could be confirmed. Anything harder to obtain is left out unless the teacher steered toward it. If a task depends on a visual, the visual prints on the worksheet that uses it, or the task is rewritten to work from what does print.